Priya leads a small internal tools team, and her manager wants build results to show up in the company's Zoom chat. A junior developer asks whether to begin by requesting a token or by writing the code that sends messages. Neither comes first. The Team Chat get-started guide in the Zoom plugin (partner-built/zoom-plugin in Anthropic's knowledge-work-plugins GitHub repository) says the first step is to pick the integration type.

There are two choices. The user type uses the Team Chat API, and its messages appear as the user. The bot type uses the Chatbot API, and its messages appear as a bot. The guide gives the reason for settling this early: "If this decision is wrong, auth/scopes/endpoints will all mismatch." Priya's team therefore decides who the messages should appear to come from before configuring authentication, scopes or endpoints.